The `cancel` method under `client.messages.batches` in the Anthropic Python SDK takes the ID of a Message Batch and asks the Claude API to cancel it. A Message Batch is a set of Messages API requests that the Batches API processes asynchronously. The call returns a batch object, and that object's `processing_status` field reads `"canceling"`.

```python
import anthropic

client = anthropic.Anthropic()

# message_batch came from client.messages.batches.create(...)
cancelled = client.messages.batches.cancel(message_batch.id)
print(f"Status: {cancelled.processing_status}")  # "canceling"
```